A team running a chemistry homework helper notices that a safety classifier sometimes declines a student's question, and they have written a retry loop that resends it to a second model. Server-side fallback on Claude Platform replaces that loop: the API retries a refused request on another model and returns one response.

To use it, send the `fallbacks` field on `beta/messages/create` with the beta header `server-side-fallback-2026-07-01`. The feature is in beta on two platforms, the Claude API and Claude Models on Google Cloud (Anthropic managed).

The supported models are `claude-fable-5-2`, `claude-mythos-5-2`, `claude-fable-5-1`, `claude-mythos-5-1`, `claude-fable-5`, `claude-opus-5-6`, `claude-opus-5-5`, `claude-opus-5`, `claude-sonnet-5-6` and `claude-sonnet-5-5`. The homework helper should check its model against those ten IDs before deleting the loop.